# Code review: a Linux setup script for the Claude Science desktop app

A lab member kept this script for an Ubuntu 22.04 workstation that already had the Linux version of the Claude Science desktop app. The app has since closed (standalone access ended December 16, 2026, or January 8, 2027 for Enterprise), so the review is for reference.

```bash
sudo apt-get update && sudo apt-get install -y curl bubblewrap
bwrap --version
claude-science serve
```

**Line 1: socat is missing.** The sandbox requires both bubblewrap and socat. The Ubuntu or Debian command is `sudo apt-get update && sudo apt-get install -y curl bubblewrap socat`. The equivalents are `sudo dnf install -y curl bubblewrap socat` for Fedora or RHEL and `sudo pacman -S curl bubblewrap socat` for Arch.

**Line 1: the release is a problem too.** Ubuntu 22.04's repositories don't carry bubblewrap 0.8.0 or later, which is the minimum. Ubuntu 24.04's do.

**Line 2: it may test the wrong binary.** A bare `bwrap` can resolve to any copy on your PATH, but Claude Science ignores PATH and runs these tools from system folders such as `/usr/bin` and `/usr/local/bin`. Use `/usr/bin/bwrap --version` and read the result before starting the app.

**Users without `sudo`.** Installing for the whole system takes root or `sudo`. Anyone lacking it should ask a system administrator, or approve a copy of their own, such as one from conda.

**The author asked whether the app would alter the lab's conda setup.** On Linux, the data lives in `~/.claude-science` and the `claude-science` command installs to `~/.local/bin`. Beyond that, the app leaves an existing conda installation, R libraries, and shell configuration unmodified.